**Q:** `claude purge` in my cleanup script fails, saying it can't prompt. Why?

**A:** Claude Code's `claude purge` command, which clears local data, can't prompt you when its standard streams are piped or redirected. Two messages report this, and each names the pair of streams involved:

- `Claude Code can't show a prompt here: stdout and stderr are both piped or redirected`
- `Claude Code can't prompt here: stdin and stdout are both piped or redirected`

Here stdin is the command's input stream, stdout is its normal output and stderr is its error output. Read which two streams your message lists, then look at how your script invokes `claude purge`. A pipe or redirect on both of those streams is what stops the prompt.